A developer at a furniture shop built a remote MCP tool that updates prices across the catalog, a job of about nine minutes. It ran to the end whenever she tested it in Claude Code. When the store manager asked for the same update in the Claude app on his desktop, the call timed out.

The two products measure different things. Claude Code limits the time between progress updates, the short messages in which a tool says how far along it is. Every update buys her tool more time there. The Claude app limits the total time of a tool call, which for a remote MCP server is four minutes on the web and desktop.

Progress updates thus cover her Claude Code users. For the manager's Claude app, she has to divide the price update into several shorter tool calls.